When its queue filled up, a grocery cooperative's prompt checker answered with HTTP 503, because the developer assumed that Anthropic would redeliver the request later, as many webhook senders do. No second delivery ever came.

Inference hooks, the Claude Enterprise feature that asks an organization's AI security server for an allow or deny verdict, retries in a single case: the connection attempt itself failed. Anthropic then waits 100ms and tries one more time. That second attempt gets no fresh timeout budget, and it carries the identical `webhook-id` header and the identical signature, so the server can use `webhook-id` as an idempotency key. After the server has sent any response, the exchange is finished and is never repeated. The 503 is a webhook failure, left to the organization's failure handling setting. The checker has to return its verdict with HTTP 200 on the delivery it receives.